**Which identifier to sign for meetings, webinars and Video SDK**

Both handshakes in a Zoom live media connection, signaling and media, need a signature whose middle value depends on the product. Meetings supply the meeting UUID. Webinars also use `meeting_uuid` rather than `webinar_uuid`, while Video SDK substitutes `session_id` for `meetingUuid`. That value sits between the client ID and the stream ID in a comma-separated string signed with the client secret:

```
HMAC-SHA256(clientSecret, "clientId,meetingUuid,streamId")
```

This is the signature format for Zoom Realtime Media Streams (RTMS) as given by the Zoom Plugin's zoom-rtms skill in the anthropics/knowledge-work-plugins repository.